**What goes in the model slot of a Bedrock invoke URL**

A cURL call to Claude Opus 5.6 on Amazon Bedrock's `bedrock-runtime` endpoint names the model inside the URL path:

```text
https://bedrock-runtime.us-west-2.amazonaws.com/model/global.anthropic.claude-opus-5-6/invoke
```

Between `/model/` and `/invoke` sits a prefix (`global`), then a period, then the base model ID `anthropic.claude-opus-5-6`. That combined value is called an inference profile ID. A longer identifier for the same profile is accepted too, its full ARN, written as `arn:aws:bedrock:{region}:{account-id}:inference-profile/{inference-profile-id}`.